Lena has just founded a company that sells scheduling software to dental clinics. She can describe her best customer in a sentence, but she has no list of companies, no names of the people who approve purchases, and no sense of whom to call first.

The Apollo plugin for Claude Code and Cowork has a skill for this, `/apollo:prospect`. Lena describes her ICP, or ideal customer profile, in plain English. The skill's pipeline then searches for matching companies, bulk-enriches their firmographic data (company-level details), finds decision makers, and reveals contact info via bulk enrichment. The result is a ranked lead table with ICP fit scores, which gives her an order to work through. Bulk enrichment consumes 1 Apollo credit per person in the batch.